A designer's mock-up for a film-festival scheduling tool shows each strand of an agent session as a tab, with a live feed inside and a trash icon on top. The developer must say which parts the API supports.

In Claude Managed Agents (beta), the matching resource is the session thread. The tabs can be filled by listing and retrieving threads, and each feed by listing or streaming that thread's events. The trash icon needs rethinking: threads have no delete method, only `archive`, which is permanent and has no unarchive.

| Python / TypeScript (`client.beta.*`) | Go (`client.Beta.*`) |
| --- | --- |
| `sessions.threads.list` | `Sessions.Threads.List` |
| `sessions.threads.retrieve` | `Sessions.Threads.Get` |
| `sessions.threads.archive` | `Sessions.Threads.Archive` |
| `sessions.threads.events.list` | `Sessions.Threads.Events.List` |
| `sessions.threads.events.stream` | `Sessions.Threads.Events.StreamEvents` |

Thread events offer no `send`. That method exists at session level as `sessions.events.send` (Go: `Sessions.Events.Send`).